`claude-api` is the name of an open-source Agent Skill that equips Claude with detailed, current reference material for building applications on Anthropic's platform. The material includes API reference, SDK documentation and best practices. It targets two Anthropic surfaces: the Messages API, and Claude Managed Agents, which is in beta. Typing `/claude-api` invokes the skill directly in any environment where it is installed.